A trial lawyer will not use a quoted line of testimony until he has seen it on the page, and the records he receives are laid out in inconsistent ways. Steno addressed both points in Transcript Genius, its transcript analysis platform driven by Claude 3 Opus. The method was prompt engineering, which means shaping the instructions given to a model. Steno used it to ensure that Transcript Genius gives accurate results and provides a hyperlink to the exact location it is citing within a transcript. Such links are especially useful to legal professionals because formatting is inconsistent across different types of transcripts. Steno gave Claude 3 Opus plenty of guidance on how different transcripts were formatted, and Anthropic's case study says this achieved the level of accuracy that attorneys demand.